`IZoomVideoSDKDelegate` is the class that a Zoom Video SDK for Windows application derives from to receive callbacks such as `onSessionJoin()`, `onSessionLeave()` and `onError(ZoomVideoSDKErrors, int)`. It has 80+ methods, and the Zoom plugin's troubleshooting guide in anthropics/knowledge-work-plugins says to implement all of them. A derived class that skips any of them produces the build error "Cannot instantiate abstract class". The guide's example gives the overrides empty bodies:

```cpp
class MyDelegate : public IZoomVideoSDKDelegate {
    void onSessionJoin() override { }
    void onSessionLeave() override { }
    void onError(ZoomVideoSDKErrors, int) override { }
    // ... all 80+ methods
};
```